# A conversation about porting a desktop agent to Claude Fable 5.2

Two engineers discussed an agent that ran on Claude Fable 5 through the Claude API.

**Priya:** I changed the model to `claude-fable-5-2` and got a 400 error right away.

**Tom:** Which computer use tool do you declare?

**Priya:** `computer_20251124`.

**Tom:** Claude Fable 5.2 rejects that entry on every platform but Amazon Bedrock. Declare `computer_toolset_20260801`, and revise the agent loop to work with the toolset.

**Priya:** We also use the beta advisor tool. Claude Opus 5.5 advises the executor, the model doing the task.

**Tom:** That pairing was fine for a Claude Fable 5 executor. A Claude Fable 5.2 executor takes only Claude Fable 5.2 or Claude Mythos 5.2, so Claude Opus 5.5 or Claude Fable 5 would give you another 400. Set the advisor's `model` to `claude-fable-5-2` or `claude-mythos-5-2`.

**Priya:** The last step sends `tool_choice` as `{type: "any"}` to guarantee a report.

**Tom:** Forcing fails as well, whether by `any` or by `{type: "tool", ...}`. Switch to `{type: "auto"}`, ask for the tool explicitly and mark it `strict: true`. JSON outputs work if the goal was only schema-valid JSON. An organization with customer-managed encryption keys has neither option on Claude Fable 5.2, so it keeps `auto` plus the instruction and validates the tool input itself.

**Priya:** Would a team going from Claude Mythos 5 to Claude Mythos 5.2 face the same list?

**Tom:** Yes. Forced tool choice, the computer use toolset and the advisor restriction all carry over as is, along with a fourth change: editing earlier turns invalidates thinking blocks.